An operations engineer is puzzled by two LLM gateways. Behind the first, a rejected `context_management` field reappears whenever a developer starts a new Claude Code conversation. Behind the second, it stays away even after `/clear`.

The error wording explains the difference. After an upstream rejects `context_management`, or another `anthropic-beta` value that Claude Code's retry by name covers, Claude Code omits it from requests in the same conversation. That lasts until the conversation ends or Claude Code rebuilds its prompt, such as when the main conversation compacts.

The omission reaches further when the error message opens with the API's own sentence for the rejection, such as `Unexpected value(s)`, or carries a `beta_header:` token. New conversations on the model that the rejected request named then omit it as well, including after `/clear`, until Claude Code exits.